**Q: I remember reading that Claude Code bumped the output token limits for Opus 4.6 to 64k by default, with a ceiling of 128k. Did I get that right, and does it apply to Sonnet too?**

Your numbers are correct, and the change came in Claude Code 2.1.77. That release increased the default maximum output token limit for Claude Opus 4.6 to 64k tokens. The upper bound went to 128k tokens, and this second figure applies to both Opus 4.6 and Sonnet 4.6. The 64k default was announced for Claude Opus 4.6 only, so Sonnet 4.6 shares the 128k ceiling while the default increase named Opus 4.6 alone.